**Smart Recording and Meeting Summary are not OAuth scopes**

Smart Recording and Meeting Summary are Zoom AI Companion account settings, and the Zoom plugin's MCP OAuth setup guide warns that they do not replace the MCP OAuth scopes. Those scopes, such as `meeting:read:search` or `cloud_recording:read:content`, are the granular permissions added to the Zoom app for the MCP (Model Context Protocol) tools. What the two settings affect is whether useful recap and transcript content exists for MCP retrieval.